**Q: Every Claude API call we make resends the same huge system prompt. What should I try first to speed it up?**

Start with prompt caching, and order the prompt so static content comes first. The cache covers the prefix up to a breakpoint, and anything dynamic placed above that breakpoint makes the request read cold, so keep changing values below it. After caching, trim or defer input that the task doesn't use.

Set expectations by prompt length. On a short prompt, the gain in seconds can be too small to see even when the cost saving is large. Time the cached and current setups in the same run, and check quality on your eval before calling the change a win.